**Pausing a headless Claude Code session at a tool call**

A headless Claude Code session sometimes needs to stop at a tool call and have the permission question reconsidered later. Release 2.1.89 supports this: the session pauses, and resuming it with `-p --resume` makes the hook evaluate again. The feature is a new permission decision for `PreToolUse` hooks, and its value is `"defer"`.